**Am I right that `funding-digest` in the S&P Global plugin for Claude outputs a PowerPoint slide rather than a long report?**

Yes. The `funding-digest` skill generates a single one-page PowerPoint slide. Its description in the S&P Global plugin's Claude Marketplace listing says the slide summarizes key takeaways from two things: recent funding rounds and notable capital markets activity. The coverage follows the user, since the summary spans the sectors or companies that the user watches. The longer document in this plugin comes from a different skill, `earnings-preview-single`, which produces a 4-5 page earnings preview for one company.